A used-bookstore chain has two jobs for the Claude API. One fills in genre and author fields for a large backlog of titles, which a script compares with catalog data. The other is an agent that works through many steps to reorganize store inventory. The developer wants the smallest Claude model for both.

It fits the first job only. The smallest model suits high-volume work with checkable outputs, not long agentic loops. In Anthropic's runs on knowledge questions, it cost a fraction as much per question as the model one tier below Claude Fable 5.1, with markedly lower accuracy. The catalog script can catch wrong fields, which makes that trade workable.

The inventory agent should stay on a larger model and be priced in cost per completed task, because a cheaper model that fails still bills its tokens, then the retry, then whatever the failure costs downstream.